A platform engineer already manages her company's Anthropic organization with Terraform. A colleague asks whether the Compliance API is switched on for the organization, and she would like her Terraform configuration to look up the answer.

The Anthropic Terraform provider, kept in the GitHub repository anthropics/terraform-provider-anthropic, includes a data source for this question: `anthropic_compliance_settings`. A data source is a Terraform block that reads information instead of creating something. This one reports whether the Compliance API is turned on for the organization.

She declares it with a local name of her choosing:

```hcl
data "anthropic_compliance_settings" "current" {}
```

`terraform init` installs the provider from the Terraform Registry when the configuration uses `source = "anthropics/anthropic"`, the only official source address. The provider is in public beta, so later breaking changes may require updates to her configuration.